**Recovering from a refused context management field**

An LLM gateway that accepts Anthropic-format requests from Claude Code but forwards them to Amazon Bedrock commonly returns an error containing text like this:

```text
context_management: Extra inputs are not permitted
```

On v2.1.304 or later, Claude Code identifies the refusal from the message wording and sends the request one more time with the field and its `anthropic-beta` value both left out. Subsequent requests leave them out as well. Earlier versions had no retry for a rejected `context_management` field or beta value.